Chen, an administrator at a design consultancy, is deciding which outside services staff may hook up to Claude Code. He wanted to permit an integration that the team already uses on claude.ai, so he entered its name. Claude Code answered with `To allow a claude.ai connector, enter its address as serverUrl`.

The integration is a claude.ai connector, and the message relates to how `serverName` entries match MCP servers in Claude Code. Two fields are in play: `serverName` holds a name, and `serverUrl` holds an address. For a claude.ai connector, the address is what Claude Code asks for. Chen finds the connector's address and enters it as `serverUrl`, which is the way to allow it, instead of trying further spellings of the name under `serverName`.